Skills fit, according to Anthropic, when an agent needs to know how a team does its work, such as the steps, rules, and judgment calls that a specialist subagent's prompt used to hold. To prevent skill sprawl, Anthropic's October 2026 article on folding subagents suggests that DRIs on each team own their skills and make sure they are well crafted, distinct, and shipped with appropriate evals. `/skill-creator` authors new skills that start well-formed and audits existing ones to trim, deduplicate, and restructure them. `/skill-doctor` shows what each skill costs and how often it is actually used, so dead weight can be deleted.